**Q: I'd like to try On demand mode in Claude, but I'm nervous it'll skip a connector I depend on. Will it?**

For most tasks it works well. In the On demand mode of Claude's Tool access setting, Claude searches your connectors (connected services) for the ones most relevant to your request and loads those. If a particular connector has to be available every time, you have two better options. You can choose the **Always available** mode, which loads all connectors at the start of the conversation and uses more conversation space upfront, or you can set that connector's access individually.